A 150,000-character result from a Model Context Protocol (MCP) tool does not reach the model whole in Claude Managed Agents (beta). Anything beyond the limit of 100,000 characters (roughly 25,000 tokens) triggers automatic handling: the platform saves the output as a file in the sandbox and hands over a cut-down preview with the path. The complete text stays readable at that path. This behavior is the platform's MCP tool output handling.